Ask how your network filters outbound traffic before writing any rule for MCP tunnels in Claude Enterprise, because the answer decides what you request. A network that matches on IP addresses should permit outbound TCP 443 for the connections to Anthropic, using the ranges labeled inbound on Anthropic's IP addresses page. A network that matches on names should permit each hostname the deployment uses, or use a wildcard for the relay hosts. A network that routes traffic through an intermediary needs a forward proxy set up for the tunnel.